**Hooks that call `npx` with no exact version**

Plugin authors whose hooks call `npx` can leave off an exact version in the command. Claude Code 2.1.359, from January 5, 2027, began pointing out such hooks with a note. That note comes from the plugin validation command, `claude plugin validate`, so an author looking for hooks that lack an exact `npx` version would run it on that release.